An open-source foundation's staff developer uses Claude Code on her own computer for work tied to a project that a teammate keeps private. When the foundation's cost tracker updates, part of that spend appears under no project at all.

The tracker reads a Usage and Cost Analytics API report grouped by project and project tag (beta, header `analytics-usage-cost-2026-08-24`), and this result is expected. Some usage from Claude Code or Cowork on a person's own computer is reported with no project ID when it is for a project that the person can't open.

Another person's private project is one way that happens. The project might also be deleted, or it might be outside the organization. A row with no project ID has no tag value either, so the private project's tags won't appear on it.